**After a dependency bump, our TypeScript service throws `TypeError: Cannot read properties of undefined (reading 'messages')` whenever it makes a cached Claude call. Where should I look?**

Search the codebase for `promptCaching`. With Anthropic's TypeScript SDK, this error typically shows up after an SDK upgrade, or when code was taken from outdated prompt caching examples. The likely culprit is a call that goes through the beta prefix:

```typescript
client.beta.promptCaching.messages.create(/* ... */);
```

Prompt caching is available directly on `client.messages`, with no beta prefix, so change each such call to this:

```typescript
client.messages.create(/* ... */);
```

You still opt in to caching on the Messages API with a `cache_control` field, set either at the top level of the request or on individual content blocks.